**Q: Our policy doesn't allow granting consent to third-party apps. Is there still a way to deploy the Claude add-in in Outlook?**

There is: use an Entra app of your own. When building the Outlook manifest with the claude-for-msft-365-install plugin, set `graph_client_id` to the client ID of a single-tenant Entra app in your organization. That app must have five delegated permissions, with admin consent granted: Mail.ReadWrite, Calendars.Read, People.Read, User.Read and offline_access. Organizations whose policy has no such restriction can leave `graph_client_id` unset, in which case the add-in uses Anthropic's multi-tenant app.